**Why does my single-session lookup have no `data` array and no messages?**

*I unwrap `data` like I do for the list, and it fails.*

For local sessions (those run on users' machines), the Compliance API's `GET /v1/compliance/apps/sessions/local/{session_id}` returns the session object at the top level, with no envelope. It is the same object that the list endpoint places inside `data`, and it holds metadata only. The transcript comes from the `/messages` path under the same ID.

```bash
curl --fail-with-body -sS \
  "https://api.anthropic.com/v1/compliance/apps/sessions/local/clls_01HxKpLmNoPqRsTuVwXyZaBc" \
  -H "x-api-key: $ANTHROPIC_COMPLIANCE_ACCESS_KEY" \
  -H "anthropic-version: 2026-10-21"
```

A malformed ID returns 400 Bad Request. The endpoint is available only to Claude Enterprise organizations and needs a Compliance Access Key with the `read:compliance_user_data` scope.